Harbor staff query a Go tide-and-berth assistant that waits for the whole job to finish before printing anything. It was built with `client.Beta.Messages.NewToolRunner` and `runner.RunToCompletion(ctx)`, and now the staff want to follow along.

The Go SDK's tool runner (beta), which executes tools whenever Claude calls them, has a separate constructor for streaming. Replace `NewToolRunner` with `client.Beta.Messages.NewToolRunnerStreaming`, which takes the same tool slice and params struct, and range over `runner.AllStreaming(ctx)`. Each outer iteration is the event stream of one API call. Here `lookupBerth` is the harbor's own tool:

```go
runner := client.Beta.Messages.NewToolRunnerStreaming(
	[]anthropic.BetaTool{lookupBerth},
	anthropic.BetaToolRunnerParams{
		BetaMessageNewParams: anthropic.BetaMessageNewParams{
			Model:     anthropic.ModelClaudeOpus5_6,
			MaxTokens: 1024,
			Messages: []anthropic.BetaMessageParam{
				anthropic.NewBetaUserMessage(anthropic.NewBetaTextBlock("Is berth 4 free?")),
			},
		},
	},
)

for events, err := range runner.AllStreaming(ctx) {
	if err != nil {
		log.Fatal(err)
	}
	for event, err := range events {
		if err != nil {
			log.Fatal(err)
		}
		fmt.Println(event)
	}
}
```